**My Claude API calls feel slow. What are my options?**

There are three main ways to cut latency, the time the model takes to process a prompt and generate output.

1. **Choose the right model.** Claude models differ in capability and performance. For speed-critical applications, Claude Haiku 5.5 has the fastest response times.
2. **Use fewer tokens.** Trim the input prompt and the expected output while keeping performance high, because the response arrives faster when there is less to process and generate.
3. **Stream the response.** With streaming, Claude starts sending output before it is complete, which can significantly improve how responsive the application feels.

Try these after you have a prompt that already works well without constraints, so that you know what top performance looks like.